Refusing a tool call that a Claude Managed Agents session is holding for a decision means telling the session which call is meant and what the verdict is. The call is identified by the `id()` of its tool-use event, and the verdict is either `Result.DENY` or `Result.ALLOW`. In the Anthropic Java SDK both go into one beta event object, `BetaManagedAgentsUserToolConfirmationEventParams`, imported from `com.anthropic.models.beta.sessions.events`.

```java
var call = event.asAgentToolUse();
client.beta().sessions().events().send(session.id(), EventSendParams.builder()
    .addEvent(BetaManagedAgentsUserToolConfirmationEventParams.builder()
        .toolUseId(call.id())
        .result(BetaManagedAgentsUserToolConfirmationEventParams.Result.DENY)
        .build())
    .build());
```